**The List Models response object**

List Models (`GET /v1/models`) in the beta Claude API returns a JSON object with four top-level fields:

- `data`: the array of models, each a `BetaModelInfo` object, with more recently released models first.
- `first_id`: a string or null, the first ID in `data`.
- `has_more`: a boolean saying whether more results exist in the requested page direction.
- `last_id`: a string or null, the last ID in `data`.

The models themselves are all inside `data`, and the other three fields support pagination.